**The gateway token in Claude Code**

The gateway token is the credential Claude Code uses for model requests in a session signed in to a Claude apps gateway through `/login`. It is used instead of Anthropic profiles and instead of any earlier claude.ai login on the machine. The upstream API key or cloud credential stays with the gateway, in the organization's infrastructure, so the developer does not hold it.